Some rules have to arrive at every agent that a dynamic workflow uses in Claude Managed Agents (beta), for example a required format for each report. Getting there takes two steps. First, put the rule in the system prompt of the agent that writes the workflow, along with the phrase "state this to every agent word for word". Second, read the workflow it wrote and search for the words of the rule.